An engineer on a video game's story-generation tool is organizing the data that Anthropic can write to the studio's bucket. He plans to search the safety-related messages for the players' prompts and the model's replies, expecting to find them quoted there.

That search would come up empty. In the Enterprise Frontier Safeguards (EFS) beta, this category is called Safety Correspondence, and it never contains prompts and responses. It has three parts: Safety Cases, Safety Notices, and the customer's own Safety Case Responses. The customer's team reviews the Safety Cases, so the studio should decide who takes on that review.

For the text of a prompt and its response, the relevant EFS category is the Transcript, a readable copy for the team. Both categories can go into customer-owned storage, a bucket in the studio's own cloud account.